A subagent's declared tool list did not limit which tool names reached the backend in the sample support desk, because the dispatch code forwarded any name it received. The audit of 2026-10-08 marked the flaw as pre-existing and gave two ways out: let it disappear as the remaining subagents are folded into the main agent, or fix it separately. The support-desk example plan in Anthropic's single-agent-loop-kit repository lists the finding under "Subagent tool dispatch" and names the function responsible, `subagents._run_tools`.